**One shared limit of 60 write requests per minute**

A Claude Enterprise organization gets 60 requests per minute for all Plugins API calls that create, change, or delete something, counted together across the organization. A script that uploads new Plugins therefore competes for that allowance with other scripts that update or remove them. To upload at all, the script needs an Admin API key carrying the `write:plugins` scope, which is the credential accepted by Create Plugin, `POST /v1/organizations/plugins`.